A financial journalist writing about Japanese bonds has today's yield in front of her. She cannot tell readers whether it is high or low without knowing where it has been over recent years and which way it has been moving.

The sixth step of the `/macro-rates` command in the LSEG Financial Analytics Plugin, part of Anthropic's anthropics/financial-services repository, supplies that historical context. It tells Claude to call `tscc_historical_pricing_summaries` for the benchmark yield RIC, the identifier of the benchmark yield, over the timeframe the user chose. Claude is then to assess two things: where current yields sit in their historical range, and the direction of the trend.

The timeframe is optional and defaults to 3Y. For a five-year comparison she runs:

```
/macro-rates JP 5Y
```